**A user of my app may come back after a weekend. I assumed an idle container gets destroyed within minutes, so is saving its ID pointless?**

Save it. Containers used by programmatic tool calling on the Claude API, which are the same ones the code execution tool uses, expire 30 days after creation. Idleness leads to a checkpoint: after about 5 minutes of inactivity the container is checkpointed, and a request that sends its ID within the 30-day window restores it. A weekend gap is fine as long as the container is under 30 days old.

The `expires_at` timestamp in the response's `container` field won't tell you that limit, because it is a shorter rolling value. A tool call that Claude's code is still waiting on is a separate matter: it times out after about 4 minutes.